**`webEndpoint` for Zoom For Government in the Video SDK**

`webEndpoint` is the `client.init` option that the Zoom plugin's framework-integrations guide sets to `'www.zoomgov.com'` in its second way of using the Zoom Video SDK with Zoom For Government (ZFG). In the same call, the second argument is the URL `'https://source.zoomgov.com/videosdk/1.11.0/lib'`. ZFG use also requires a separate SDK key from marketplace.zoomgov.com.

```javascript
client.init('en-US', 'https://source.zoomgov.com/videosdk/1.11.0/lib', {
  webEndpoint: 'www.zoomgov.com',
});
```